The session tool runner in the Claude Managed Agents SDKs (Python, TypeScript, Go) acts on the first confirmation that a custom tool call receives, regardless of who sent it. A confirmation is the `user.tool_confirmation` event that allows or denies a call awaiting approval. Because the sender makes no difference to the runner, an agent with access to API credentials can approve its own call. Keep those credentials somewhere the agent cannot reach.